Wei is building a standard Windows image for a research team and sees that `ssh` is already present. He wonders whether that copy is good enough for Claude Desktop, and whether one scientist's preferred third-party `ssh` program counts.

For Claude Desktop's SSH remote sessions on Windows, the device needs a usable OpenSSH client. Unless `sshClientPath` is set, usable means Microsoft OpenSSH (Win32-OpenSSH) 9.4 or later. The device's security software also has to let that client run.

If `sshClientPath` is set to name a specific program, Wei checks that program instead. With `sshTransport` set to `system-openssh`, the program can also be a client that isn't Microsoft's, which covers the scientist's request. One exception applies: a client that isn't Microsoft's doesn't connect when the setting comes from the Enterprise Admin Console.